An application that streams all its responses from Claude Fable 5.2, Claude Fable 5.1, Claude Mythos 5.2 or Claude Mythos 5.1 can still refresh its prompt cache during pauses. How a response is transported has no place in the cached prefix, so a non-streaming copy of the previous request reads the same entry with no penalty. For that one refresh call, the `max_tokens: 0` keep-alive, the application sends the request with `stream` off, since `stream: true` is a rejected combination there.